`PermissionPolicy` in C# and Go, `permissionPolicy` in Java and PHP, and `permission_policy` in Python all name the setting that gives a Claude Managed Agents (beta) tool its permission policy. The setting matters when you wrap a Model Context Protocol (MCP) server as custom tools, which are tools that your own worker runs. A custom tool declared without the setting gets `always_allow`. Tools in the MCP toolset start from a different default, `always_ask`, and wrapped tools do not inherit it. Put an explicit policy on each wrapped declaration.